`https://api.anthropic.com/v1/compliance/organizations/{org_uuid}/settings` is the URL for effective organization settings in Anthropic's Compliance API. A GET request to it returns the settings in force for a single organization and carries a Compliance Access Key header and a version header:

```bash
curl --fail-with-body -sS \
  "https://api.anthropic.com/v1/compliance/organizations/91012d09-e48b-438e-a489-1bebfd8fa6f9/settings" \
  -H "x-api-key: $ANTHROPIC_COMPLIANCE_ACCESS_KEY" \
  -H "anthropic-version: 2026-10-21"
```

Substitute the UUID of one of your parent's linked organizations. The parent organization's own UUID is not a valid target.